Jun is writing upload-related code for anthropic-sdk-typescript. To be helpful, he plans to reorder parts of the user's request, fill in some values, and reject file types he believes are unsupported before anything is sent.

The repository's CLAUDE.md says to send what the caller passed. Contributors don't hoist, merge, reorder, default, or drop parts of a request the caller built. Validation belongs to the API as well: it rejects media types, lengths, and formats it doesn't support, and the caller gets an actionable error.

A client-side check is reserved for something the API never sees, such as the size of a local file. If the client needs a cap for its own safety, that cap must be configurable. Jun removes the rewriting and the file type check, and exposes his safety cap as a setting the caller can change.